Add-on plugins from the financial services marketplace in Cowork are chosen by workflow need: a deal team might want private equity, while a research analyst might want equity research. Those add-ons are the second step of installation, because they use shared tools and data connectors supplied by another plugin. With the marketplace added in Cowork, the first plugin to install is therefore the core one, named financial analysis.